A product manager is sketching several agents and an internal application that would run in her company's own data center. Before assigning a model to each, she needs to know which ones she can count on having there.

Claude via AWS AI Factories, the offering in which AWS builds and operates a dedicated Claude deployment at a customer's site, lets customers build agents and applications with Claude Opus, Claude Sonnet, and Claude Haiku models. Claude Fable models come with a condition: Anthropic said access to them will vary by geography. She can therefore plan around Opus, Sonnet, and Haiku, and she should treat any design that depends on a Fable model as contingent on where the data center is located. The models are served through Amazon Bedrock inside the deployment.